**Getting a Monday list of what you still owe**

To see one line per unfinished promise each week, along with how long each has been open, paste this request into a Slack channel containing just you and Claude, where you have been logging your commitments:

```text
@Claude every Monday at 9am Pacific, read this channel and post one line per thing I said I'd do that isn't done yet, with how long it's been open. Check anything linked before calling it done. Keep listing each item until I mark it with a ✅.
```

The time needs a named timezone because scheduling uses UTC. This sets up Claude Tag's weekly sweep of open follow-ups.